WebRTC mode is an option of the Zoom Video SDK for Web that the Zoom plugin's video-sdk/web skill describes as direct peer-to-peer streaming with HD video support. It is enabled when the client is initialized, by setting `webrtc: true` in the options object passed to `client.init()`. The skill's example sets `patchJsMedia: true` alongside it.

```javascript
await client.init('en-US', 'Global', {
  patchJsMedia: true,
  webrtc: true  // Enable WebRTC mode
});
```